# Tool reference: the 18 tools of merchant-mcp-server by kind

The merchant-mcp-server in anthropics/commerce-agents gives a merchant agent hosted on Managed Agents 18 tools. Several reads record provenance, and most writes require it.

**Reads that record something (six).** `get_business_snapshot` and `query_metrics` keep the values that `present_metrics` resolves. Campaign provenance comes from `get_campaign_performance`, listing provenance from `search_listings`, and change provenance from `get_pending_changes`. A call to `get_listing` records provenance and counts as the full-record read required for an edit.

**Plain reads (four).** These are `get_inventory_alerts`, `get_order_issues`, `get_pricing_context` and `recall_memories`.

**Staged writes (five), each checked by guardrails.**

| Tool | Requirement |
|---|---|
| `stage_listing_update` | Provenance and a `get_listing` read |
| `stage_price_update` | Provenance |
| `stage_inventory_action` | Provenance |
| `stage_promotion` | Provenance and a depth cap |
| `stage_campaign` | Provenance when a campaign is named |

**Other writes (three).** `discard_change` depends on change provenance. `save_memory` is validated and filtered. `apply_change` makes a change live; it depends on change provenance and has its guardrails checked again. Both `save_memory` and `apply_change` are marked `always_ask`, the setting under which the platform prompts for approval.

The server's test suite exercises these tools over an in-memory MCP session:

```bash
pytest merchant-agent/managed-agents/merchant-mcp-server/tests
```